Claude for small business divides the work so that Claude drafts and prepares while the owner stays in control. The owner chooses which tools Claude connects to and how often it asks for approval. Payroll is one clear example from Anthropic: Claude sets it up, and the owner submits it. Claude doesn't file anything on the owner's behalf.